"200 users in the billing team" counts as an impact assessment, whereas "Everyone" does not. Confidence in a change is no reason to skip a rollback plan, and telling people early matters because previews build buy-in while surprises produce resistance. This advice on specificity, rollback and early communication makes up the three tips given in the `/change-request` skill of Anthropic's Operations plugin.